# Annotated email to a customer's billing admin

A platform that bills Claude API usage to customers through linked billing (Claude Platform OAuth, beta) began receiving 402 `linked_organization_spend_limit_reached` for one customer. Its engineer wrote the following.

> Requests charged to your Claude organization are being refused. Could a colleague with the Admin or Billing role review three items in the Claude Console?
>
> 1. The spend cap for our app, on its page at platform.claude.com/keys/linked-platforms. It can be set or raised there.
> 2. Your organization's monthly spend limit, at platform.claude.com/spending/spend-limits.
> 3. Your credit balance, at platform.claude.com/spending/billing, where credits can be bought.

**Why three items?** The refusal doesn't identify which one triggered it, so each needs a look.

**Why point at the app's own page?** A cap set there replaces the default cap that the customer chose for all linked platforms. Raising the default won't help while an app-specific cap is in place.

**What if the app weren't live yet?** The email would need a caveat. A cap can't go above $50 USD until the app is live, so a refusal at $50 USD continues until the next month begins (UTC).

**What does the code already tell the engineer?** If missing credit is the cause, it was missing when the request arrived, at an organization with billing set up. An organization that never set up billing gets 403 `user_profile_not_billable`. Credit that runs out after Claude starts replying gives 402 `linked_organization_billing_unavailable`, a code that a suspension can produce as well. Those codes call for different emails.